Model gateway requirements exist for self-hosted Claude Managed Agents, and they become the target when a gateway rejects part of what the server sends. The evidence is in the gateway's own log. If every turn fails and that log shows a refusal of part of the request, change the model gateway so that it meets those requirements. The gateway's address and credential are worth verifying first, since they are the initial checks for this symptom.